**Q: I implemented `read_console` and `javascript_exec` in my driver, but they're still not offered. What am I missing?**

Those members start out off. In the Anthropic TypeScript SDK's beta browser toolset (`browser_toolset_20260801`), the `configs` option switches individual member tools on or off, using the form `{ <member>: { enabled: boolean } }`. With `configs` unset, four members stay disabled: `file_upload`, `read_console`, `read_network` and `javascript_exec`.

```ts
const browser = new MyBrowser(backend, {
  configs: { read_console: { enabled: true }, javascript_exec: { enabled: true } },
  confirm,
});
```

`MyBrowser` is your driver and `confirm` is your approval callback. The callback is mandatory here, because `javascript_exec` and `file_upload` cannot be enabled without a `confirm`.